**The `anthropic-version` header on Get Review Item**

`anthropic-version` is an optional request header on Get Review Item (`GET /v1/compliance/review/items/{item_id}`), the beta Compliance API endpoint of the Claude API that retrieves a message flagged for review. The sample curl calls set it to `2026-10-21`:

```bash
-H 'anthropic-version: 2026-10-21'
```

That value appears unchanged in all three places the endpoint is shown: the direct Anthropic API, Claude Platform on AWS, and Google Cloud (Anthropic managed). The host and the authentication differ among them, while this line stays put.